**The `multiagent` parameter in Claude Managed Agents**

`multiagent` is an argument to `client.beta.agents.create` that makes an agent a coordinator, one that delegates work to other agents. It takes `"type": "coordinator"` and an `agents` list of child agent ids, called the roster. Claude Managed Agents (beta header `managed-agents-2026-04-01`) injects the spawn and delegation tools automatically from that roster. In this Python example, `standards_researcher` and `lesson_writer` are agents created earlier:

```python
coordinator = client.beta.agents.create(
    name="unit_planner",
    model={"id": "claude-sonnet-5-5"},
    system="You plan one-week teaching units.",
    tools=[{"type": "agent_toolset_20260401"}],
    multiagent={
        "type": "coordinator",
        "agents": [standards_researcher.id, lesson_writer.id],
    },
    betas=["managed-agents-2026-04-01"],
)
```